On Claude Models on Google Cloud (Anthropic managed), Google Cloud IAM fills the role of access control for Claude Managed Agents (beta). That role does not include stopping work. If you remove access through IAM while a session is running, the session is not stopped. The same is true of a scheduled deployment, the resource that starts sessions on a schedule. Treat access removal and stopping as two separate tasks, and handle the second with Managed Agents controls: interrupt the session, then pause or archive the deployment.